**Protection and clarity as the aim behind Anthropic's terms reviews**

Giving users the highest level of protection and clarity is the goal Anthropic cites for looking over its own policies and terms. The statement accompanied a concrete revision in 2024: subscribers who had bought a consumer service like Claude Pro through an app got clearer wording on payment and management in the Consumer Terms of Service update effective May 1, 2024.